At startup, a call-center analytics service asks the Claude API which models may take over a declined request. The response has no such list, although the request sends a `fallback-credit` beta.

The Models API returns the list in `beta_model_info.allowed_fallback_models` on `beta/models`, but only when the request sends a `server-side-fallback` beta. A `fallback-credit` beta alone leaves the field out, so adding the `server-side-fallback` beta fixes the lookup. It works on the Claude API, Claude Platform on AWS and Claude Models on Google Cloud (Anthropic managed).

The field names the permitted fallback models, meaning those that a `fallbacks` list or a retry redeeming fallback credit may use. It can't tell the service where `fallbacks: "default"` sends a given refusal, because the Models API doesn't publish that routing.